**Zero tokens for the files left unopened**

Pipeline data and usage analytics are irrelevant to someone asking about revenue, and in an Agent Skill they cost nothing in that case. Take a `bigquery-skill/` folder whose `SKILL.md` points to three files under `reference/`. Claude opens `SKILL.md`, follows it to `reference/finance.md`, and reads that one file through bash, leaving `sales.md` and `product.md` untouched at zero context tokens until a task needs them. Such selective loading depends on Skills living on a filesystem, and its name is progressive disclosure.